A team lead named Ingrid notices that the reporting helper in her Claude Code project has both written instructions against changing data and a script that blocks changes. She asks whether one of them is redundant.

They play different roles in the `db-reader` subagent example. The system prompt is the first layer. It casts the subagent as a database analyst with read-only access who executes SELECT queries, and it says:

```markdown
You cannot modify data. If asked to INSERT, UPDATE, DELETE, or modify schema, explain that you only have read access.
```

Because the prompt already tells the subagent to refuse write requests, the `PreToolUse` hook, which checks each Bash command before it runs, acts as a backstop. The hook blocks only commands containing common SQL write keywords and lets other writes through, so Ingrid should also connect the subagent with a read-only database user.